Suppose Claude Sonnet 5.5 alone misses too many defects in a large codebase and Claude Opus 5.5 alone costs too much. Anthropic's internal defect-search benchmark on Claude Managed Agents measured a setup between them. It scored 7.1 points of mean F1 above solo Claude Sonnet 5.5, roughly tied solo Claude Opus 5.5 at `medium` effort for 31% less, and gave up 1.9 points to solo Claude Opus 5.5 at `high` for a 41% saving. That result, 0.831 at $139 USD per run, came from a Claude Opus 5.5 orchestrator directing Claude Sonnet 5.5 subagents.